Low-freedom instructions in an Agent Skill give Claude a specific script with few or no parameters. They are the right choice when operations are fragile and error-prone, when consistency is critical, or when a specific sequence must be followed. A database migration shows the style:

````markdown
## Database migration

Run exactly this script:

```bash
python scripts/migrate.py --verify --backup
```

Do not modify the command or add additional flags.
````

The analogy is a narrow bridge with cliffs on both sides, where only one way forward is safe.